**How the `auto` permission policy decides in Claude Managed Agents**

A permission policy in Claude Managed Agents controls whether an agent's tool calls run automatically, wait for approval, or are each judged by the server. The third behavior belongs to the `auto` policy, written `{"type": "auto"}`. It is accepted wherever a `permission_policy` field is: in a toolset's `default_config`, in a single entry of `configs`, on the agent toolset or on an `mcp_toolset`, and on a custom tool (a tool that your own application executes).

The verdict is made per call. The server looks at the call's input and at what the session contains up to that moment, so two `bash` calls in one session may be handled differently. Every call ends in exactly one of three ways.

*It runs.* The server determined that the call is safe, and it executes the way it would under `always_allow`. Your client is not consulted. Custom tools differ, since your application runs them: the call arrives at your client marked `allow`.

*It is denied.* The server evaluated the call as high-risk, and the tool does not execute. The agent gets an error tool result with `is_error: true` and the text `Permission to use {tool_name} has been denied.` The session keeps running, and your client has no way to reverse the decision.

*It pauses.* The server reached no determination. The session stops exactly as it does under `always_ask`, and it waits for your client to send a `user.tool_confirmation` event.

Of the three outcomes, only the pause gives your client an approval decision to make.